**Starting from the latest default branch in a sandboxed Claude Code session**

Getting an up-to-date starting point takes a manual step for people who run Claude Code with the sandbox. An existing worktree, meaning a separate checkout on its own branch, reopens at its old tip when the sandbox is restricting file writes or is enabled in the worktree's or main checkout's `.claude` settings files. With the default `"fresh"` base, the way to the newest default branch is to run the fetch first:

```bash
git fetch origin
```

After that, pass a new name, not a previously used one, to the `--worktree` flag.